**Admin access needed** in Anthropic's Verification Portal means the logged-in person is not an admin or owner of the selected Anthropic organization, so they can't link the Claude Platform user profile that your enrollment link was made for. They can switch to an organization where they do hold one of those roles. Failing that, tell the end customer that an admin or owner of their Anthropic organization has to open the link.